**My parser reads `text` from the advisor result and sometimes finds nothing there. How do I tell which shape I got?**

Branch on `content.type` inside the `advisor_tool_result` block. A successful call to the Claude Messages API advisor tool (beta, header `advisor-tool-2026-03-01`) comes in one of two variants, and the advisor model you configured decides which.

The type `advisor_result` means readable advice in `text`, as `claude-opus-4-8` returns:

```json
{"type": "advisor_result", "text": "Use a channel-based coordination pattern."}
```

The type `advisor_redacted_result` means encrypted advice in `encrypted_content`, as `claude-opus-5-6` returns:

```json
{"type": "advisor_redacted_result", "encrypted_content": "EqQBCkYIBRgCIiQ5..."}
```

Both snippets show the `content` object. The encrypted variant is still a success: the executor, your request's main model, can read that advice even though your application can't.